Three features are on a freelance developer's list for a coaching business: a backend that hears about finished Zoom sessions, a live status board, and a custom in-call page. She assumes a single set of credentials will do for all of them.

The event-subscription guide in the partner-built Zoom plugin for Claude shows that each pattern has its own requirement.

- Webhooks (server-side HTTP events, for the backend) require an event subscription in the app config.
- WebSockets (low-latency events, for the status board) require Server-to-Server OAuth plus an event subscription.
- The Meeting SDK (client-side events, for the in-call page) requires an SDK Key/Secret plus signature generation.

Her setup therefore has three parts: configure the event subscription, add Server-to-Server OAuth for the WebSocket route, and obtain the SDK Key/Secret along with code that generates signatures.